Each time Felix replaces a host during working hours, the developers' Claude Code sessions on it start draining as soon as the stop signal arrives. He wants them to get another half hour.

The Claude Code self-hosted runner (public beta on Team and Enterprise plans) offers `--defer-shutdown-max-min <n>` in v2.1.238 or later. On the first `SIGTERM` or `SIGINT`, the runner keeps serving the sessions that are already attached instead of draining them. N minutes later it releases whatever is still attached and exits. The default, `0`, disables the behavior.

Felix must raise his host's stop timeout first, and only then set the flag:

```bash
claude self-hosted-runner --environment-secret-file /etc/runner/secret --defer-shutdown-max-min 30
```

The matching variable is in milliseconds, so the equivalent is `SELF_HOSTED_RUNNER_DEFER_SHUTDOWN_MAX_MS=1800000`.